**Asking about a stored photo or chart**

An app that has uploaded a WebP product photo to the Claude Files API can ask questions about it without resending the picture. The same holds for JPEG, PNG and GIF uploads. The user message pairs a question with a reference to the file's ID, and for these four formats that reference is an `image` content block whose `source` has the type `"file"`. The message `content` for a Messages API request looks like this:

```json
[
  { "type": "text", "text": "What does this photo show?" },
  {
    "type": "image",
    "source": { "type": "file", "file_id": "file_011CPMxVD3fHLUhvTqtsQA5w" }
  }
]
```